**Did Claude help YMCA South Australia with bidding for government work, or with anything technical?**

Both, per Anthropic's case study. Tender submissions are the proposals YMCA South Australia writes to win and retain government contracts. With Claude, the organization reported 20–30% time savings on creating tender content, along with measurable improvements in submission quality.

On the technical side, work that once required contracted developers is now handled internally. The case study names HTML/CSS development, email template coding and integration troubleshooting among the tasks that moved in-house.